The scope `read:org_audit`, selectable on an Enterprise Admin API key for Claude Enterprise, opens read access in five places at once. In Admin API user management it covers every read endpoint, and the same is true for the Compliance API. In the Plugins API it covers each `GET` endpoint. It also covers each Connectors API `GET` endpoint and the read endpoint for the IP allowlist; those last two are in beta.